Customers of a no-code chatbot builder choose their Claude model from a dropdown. The developer is adding a toggle labelled "try another model if declined" and needs to know which dropdown choices should enable it.

The toggle maps to server-side fallback, a Messages API beta that uses the `fallbacks` field and the `server-side-fallback-2026-07-01` beta. Ten models support it:

- Fable: `claude-fable-5-2`, `claude-fable-5-1`, `claude-fable-5`
- Mythos: `claude-mythos-5-2`, `claude-mythos-5-1`
- Opus: `claude-opus-5-6`, `claude-opus-5-5`, `claude-opus-5`
- Sonnet: `claude-sonnet-5-6`, `claude-sonnet-5-5`

The builder can check the selected model ID against these ten. The platform has to qualify as well: the beta runs on the Claude API and on Claude Models on Google Cloud (Anthropic managed). For a dropdown choice outside the list, client-side fallback, in which the SDK performs the retry, is the alternative.